A parser that assumes both fallback credit fields always appear together on a Claude refusal can break on some cloud platforms, where the token has a value and its companion field is absent. Where the companion is present and `true`, the beta feature accepts the unchanged request as a redeeming retry too, unless server or MCP tools had already run before the refusal. That companion field is `stop_details.fallback_has_prefill_claim`.